Aisha keeps her shell and git configuration carefully organized. She notices that git never lists `.claude/settings.local.json`, her personal Claude Code settings file for the project, although the project's `.gitignore` doesn't mention it.

Claude Code put the pattern `**/.claude/settings.local.json` in her global git excludes file. It does so the first time it writes the local file in a git repository that isn't already ignoring it. Which file receives the pattern depends on her setup:

- If her global git config sets `core.excludesFile` to an absolute or `~`-prefixed path, that file is used.
- Otherwise it is `$XDG_CONFIG_HOME/git/ignore`.
- In that second case, if `XDG_CONFIG_HOME` is unset, it is `~/.config/git/ignore`.

Aisha's global config has no `core.excludesFile` entry and she has not set `XDG_CONFIG_HOME`, so `~/.config/git/ignore` is the file to open.